Finding history edits in live Claude API traffic without risk takes only one addition: send `anthropic-beta: thinking-binding-controls-2026-08-01` and leave `block_binding` out of `thinking`. Enforcement is not turned on by this beta header, and the model's input stays the same. Provided the request returns without an error, each thinking block that failed the preserved-thinking check (because something earlier in the conversation changed) appears in the response as an entry of type `thinking_mismatch_allowed`.